An unwanted certificate authority (CA) can remain active on a Claude Enterprise MCP tunnel even after the leaked credential has been revoked, which is why certificates and tokens get checked as the next step. A legitimate CA may also have been revoked by someone else. Both changes are within reach of anyone holding an unrevoked setup token, the credential that allows CAs to be added and revoked.